**`MONGO_URI` in the MongoDB fraud-review cookbook**

`MONGO_URI` is the MongoDB credential used in Anthropic's cookbook "Fraud Review Agent with MongoDB Atlas and Claude Managed Agents". According to the `mongodb_on_cma` README in claude-cookbooks, the notebook's connection pattern keeps it on the developer's side of the boundary. `pymongo` runs in the notebook's host-side handlers, never in the agent context or its sandbox. Path B is a separate arrangement: its self-hosted sandbox image, in `self_hosted_sandbox/`, includes `pymongo` and treats `MONGO_URI` as an ordinary container environment variable.